After a brewery group added a newly bought cider maker as a child organization, its weekly per-project Claude spending report began returning `400`. The Java code and the group-level key hadn't changed.

This report uses the usage and cost analytics API, which is in beta under the header `analytics-usage-cost-2026-08-24`. A parent organization's key can group by `claude_project_id` or filter by `claude_project_ids` (Java: `claudeProjectIds`; curl: `claude_project_ids[]`) on one condition: every organization that the request reads has access to project tags. One organization without access, here the cider maker, makes the whole request fail.

To leave that organization out, the developer names the ones to keep. The parameter is `organization_ids`, spelled `organizationIds` in Java, `organizationIDs` in PHP, `OrganizationIds` in C#, `OrganizationIDs` in Go, and `organization_ids[]` in curl. It should list every organization except the one that lacks access.